Code-based grading is the eval method in which your code checks a model's answer in one of two ways: the answer matches its expected answer exactly, or it contains a key phrase. Claude Academy's Introduction to Evals course ranks it as the quickest and most reliable grading method, and it scales to any number of cases (inputs paired with expected answers). A project ID such as `MER-2524` suits it, since an ID is either right or wrong.